**What `!fast off` leaves unchanged**

In Claude Tag (Team and Enterprise plans), `!fast off` returns a Slack thread from fast mode to standard speed:

```text
@Claude !fast off
```

The command does not restore the earlier model. Fast mode runs on Opus models, so Claude may have moved the thread to Opus when it was enabled, and such a thread remains on Opus afterward. Going back to the previous model requires asking Claude to switch.